After Anthropic sent a message naming one of its cases, a car rental company's booking bot team saw the case's last-changed time move forward over HTTP while the copy in their cloud bucket kept the old time. They suspected a stale file.

Both values can be right. In the Safety Cases API (in beta, part of the Compliance API), a Safety Case's `updated_at` also changes when a Safety Notice, a message from Anthropic, names that case. In a Safety Case file, the copy that Anthropic can write to a bucket in the company's cloud account, `updated_at` changes only when Anthropic writes the file.

The timestamps differ in precision too. The API gives fractions of a second, such as `2026-11-23T18:42:07.106255Z`, while the file gives whole seconds, and the file's `created_at` can be slightly earlier. Comparing times for equality will therefore report false mismatches, so the team should pair the copies by `id`.